The desktop in the back office of Hana's bike shop still runs Ubuntu 20.04. When she tried to put the Claude desktop app on it, apt halted with `The following packages have unmet dependencies` and listed `libc6 (>= 2.34)`.

With Claude Desktop on Linux (beta), the dependency that apt names points to the cause. The same kind of failure can also appear as `Unsatisfied dependencies`. When the named item is `libc6 (>= 2.34)`, the distribution is older than the Claude Desktop package supports. Ubuntu 20.04 ships `libc6` 2.31, which falls short of the required 2.34.

The remedy is to upgrade the operating system. Hana needs Ubuntu 22.04 or later, or Debian 12 or later, and can then install Claude Desktop again.